The changelog of the Model Context Protocol (MCP) Transports Working Group charter gained an entry dated 2026-11-06 about leadership. It recorded that the group's roster listed Shaun Smith and Kurtis Van Gent as WG Leads, and it linked to pull request 71 in `modelcontextprotocol/transports-wg`. WG Leads autonomously decide meeting logistics, scheduling and the prioritization of proposals within the group.